**Where's the version cutoff for Opus and Sonnet holding on to earlier thinking? I figured it was 4.5 for both.**

The cutoffs differ. On the Claude API, when a request does not include the `clear_thinking_20251015` strategy, the defaults are:

| Class | Keeps all prior thinking | Keeps thinking only for the turn in progress |
| --- | --- | --- |
| Opus | Claude Opus 4.5 and later | Claude Opus 4.1 and earlier |
| Sonnet | Claude Sonnet 4.6 and later | Claude Sonnet 4.5 and earlier |

Claude Opus 4.5 therefore retains prior thinking, while Claude Sonnet 4.5 does not. `clear_thinking_20251015` is the thinking block clearing strategy of context editing, in beta under the header `context-management-2025-06-27`, and including it overrides the default.